`contact_center_user:write:admin` is described among Zoom's classic OAuth scopes as "View and manage all contact center user's details". It covers creating, updating and deleting Zoom Contact Center user profiles, each with a single-profile API and a batch API. Status changes have two forms as well, Update a user's status and Batch update user status. The remaining APIs are Assign inbox access users, Unassign inbox access users and Command control of a user. The Zoom plugin in anthropics/knowledge-work-plugins lists it in `classic-scopes.md`.